**Q: I just became an organization owner in Claude for Government. Where can I see how much we're using Claude and how fast our credits are going?**

Open the **Analytics** page in the organization admin portal. It is built for organization owners who need to understand how their organization uses Claude and how quickly it is consuming credits. The page shows requests, tokens, spend, active users, top users, and credit balance over time across your organization. If you have to report these numbers to someone else, you can download the data as CSV files. Keep in mind that spend figures and the credit panel appear in the **Self-managed tiers** view, not in the **Anthropic-managed tiers** view.